**I added a new agent file, merged it, and CI ran `ant apply --yes` successfully. But the agent never got created. Did I miss something?**

The directory argument is missing. The `ant apply` command of the `ant` CLI syncs Claude API resources with files in your repository, and it tracks the ones it manages in a lockfile, `claude-lock.json`. A bare `ant apply --yes` reconciles only the files that this lockfile already tracks, so a freshly added file is skipped.

Name the project directory, and run the step on your default branch after merge:

```bash
ant apply --yes .
```

The trailing `.` points the command at the project directory, which lets it pick up your new agent file along with the tracked ones.